**Q: Users occasionally get two notifications for one idle session. I suspect Managed Agents webhook retries. I figured each attempt has a fresh ID, so what can I even dedupe on?**

The ID isn't fresh. The top-level `event.id` of a Managed Agents webhook identifies the event, not the delivery attempt, and every retry carries it unchanged. Record the IDs you have handled. When one repeats, acknowledge the delivery, for example with a 204, and skip the processing. In a Python Flask handler, where `event` is the result of `client.beta.webhooks.unwrap()` and `seen_event_ids` is your own record of handled IDs:

```python
if event.id in seen_event_ids:
    return "", 204
seen_event_ids.add(event.id)
```

The `webhook-id` header holds the same value as `event.id`.